Priya, a librarian who maintains her branch's catalogue scripts, wrote a Claude Code shortcut that works for one-word titles. She does not know what happens when a colleague types a title with spaces or quotation marks, or passes nothing at all.

Her shortcut is a slash command, and the `testing-strategies.md` reference in the plugin-dev plugin's command-development skill (GitHub repository anthropics/claude-plugins-official) recommends edge-case tests for these inputs. It lists empty arguments, then arguments containing spaces, dashes, underscores, slashes and nested quotes:

```bash
> /cmd ""
> /cmd '' ''
> /cmd "arg with spaces"
> /cmd arg-with-dashes
> /cmd arg_with_underscores
> /cmd arg/with/slashes
> /cmd 'arg with "quotes"'
```

Priya replaces `/cmd` with her command's name and runs each line in Claude Code. The reference gives the reason for testing in general: it confirms that commands work correctly and handle edge cases, and a systematic approach catches issues early.